# Decision Guide: Standing Weather Report or On-Demand Status in the On-Call Kit

Teams running the On-Call Kit (GitHub: anthropics/oncall-kit) have two ways to learn the current state of things from Claude in their incident channel. Both are described in `templates/routines.md`, the file of paste-ready standing instructions called routines.

**Option A: ask when someone needs to know.** On-demand answers need no standing routine. Anyone in the channel can simply ask:

```
@Claude what's the state of things — safe to merge?
```

This suits a team whose status questions come up occasionally, because nothing has to be installed first.

**Option B: paste routine 6, the weather report.** This routine is opt-in, and its heading directs readers to the file's cost paragraph before they paste it. It suits a team that wants a report page kept current without anyone asking.

**What the cost paragraph says.** The kit deliberately has no polling status service. The weather routine's schedule fires often, but a cadence guard, Phase 0 of the weather skill, decides whether each firing does any work, and most firings end after two reads. The template's placeholder target gaps for that guard are 10 minutes while a page-severity incident is open and 60 minutes when things are quiet. The kit's rough token anchors put a full weather cycle at about 2–5k tokens and an early exit at about 0.3k. It calls these figures model- and stack-dependent, says to treat them as order-of-magnitude, and advises measuring during the pilot.

**How to choose.** A team that only needs an answer at particular moments, such as before a merge, can leave routine 6 uninstalled and ask in the channel. A team that wants a standing report should read the cost paragraph and then opt in.